Yuki's team shares a list of external tool servers in their repository. She had approved one of them long ago, but after updating, Claude Code asked her to approve it again.

The shared list is the project's `.mcp.json` file, which defines MCP servers for everyone working in the project. Claude Code 2.1.323 changed how approvals for those project servers are matched: an approval must match the server's exact name. When an approval entry is written in another spelling, Claude Code asks again.

Yuki compared her approval entry with the server name in `.mcp.json` and found they were spelled differently, which accounts for the new prompt. An entry that uses the server's exact name is the one that matches.